**Q: Only getting 20 Claude Tag Bundles per call. How do I get more?**

Twenty is the default page size for the Claude API's beta List Bundles endpoint, `GET /v1/organizations/claude_tag/bundles`. Change it with the optional `limit` query parameter, which sets the number of items returned per page and takes an integer from 1 to 100. This request asks for the maximum:

```bash
curl "https://api.anthropic.com/v1/organizations/claude_tag/bundles?limit=100" \
    -H 'anthropic-version: 2026-10-21' \
    -H 'anthropic-beta: experimental-claude-tag-2026-10-21' \
    -H "Authorization: Bearer $ANTHROPIC_API_KEY"
```

One page holds 100 Bundles at most. To read beyond that, take the `next_page` cursor from the response and send it as the `page` query parameter in a follow-up request.